**Infor Industry AI for Claude: an overview**

Infor Industry AI for Claude is a plugin listed in the Claude marketplace at claude.com/marketplace/plugins/infor-industry-ai-for-claude. It is meant for three kinds of people who work in Infor M3: buyers, production planners and customer service reps. The plugin has one stated prerequisite, the M3 connector (M3 BE MCP).

Each of the three roles gets its own area of coverage. Buyers get a morning view and an impact analysis for delayed purchase orders (POs). Production planners get their at-risk manufacturing orders, together with fixes. Customer service reps get handling of rush orders.

The marketplace listing makes two claims that apply across all of this work. The first concerns the data: the plugin operates on live M3 data. The second concerns control, and the listing's own words are "every change behind an explicit yes." By that description, a change waits for a clear approval whether it arises in a buyer's, a planner's or a rep's task.

Four components are included in the plugin:

- `m3-buyer`
- `m3-customer-service-rep`
- `m3-foundation`
- `m3-production-planner`

Three of these names match the three roles that the plugin serves. The remaining one, `m3-foundation`, is not tied to a particular job, and the listing describes it as serving any role.